**Q: We're on Claude Enterprise and I want to share a skill I built with our whole design group, but I can't. What has to be switched on?**

An admin has to open the design group's visibility settings and turn on **Share resources with this group**. If your organization uses custom roles, the **Share skills with groups** capability must also be enabled for your role, since you're the one sharing. The organization-level **Share with groups** toggle is off by default too, so ask the admin to enable it. Once those settings are on, users can share skills with the group. One exception applies: if the Primary Owner has applied the HIPAA configuration to Claude Code (local mode) and Cowork (local mode), members can't share skills with a group, and no setting turns that on.